**Correcting a line in the architecture review**

A slide for a stock-photo captioning tool claims, "Safety review records exist only in our bucket." An engineer checking the deck finds that the sentence overstates what customer-owned storage does under Enterprise Frontier Safeguards (EFS, in beta).

Sending Safety Cases to a bucket in the company's own cloud account determines where the team receives them. Wherever they're delivered, Anthropic also keeps a record of Safety Correspondence, meaning Safety Cases, Safety Notices, and the customer's Safety Case Responses. Authorized Anthropic personnel can read that record.

The record has a firm limit: it doesn't contain prompts or responses. The engineer rewrites the slide to say that Safety Cases are delivered to the company's bucket, that Anthropic holds its own record of Safety Correspondence, and that no prompt or response text appears in that record.